**Q: Weird one. I sent a single message to my Claude Managed Agents session and got two `workflow_run.created` events, the second one after the first run had ended. Bug on my side?**

Not necessarily. With dynamic workflows, the beta feature that lets an agent write workflow programs and start runs of them, the agent can start a new run when it reads an earlier run's result. One message can therefore lead to more than one run.

Your completion logic has to allow for this. Reaching zero open runs once isn't final, so check again. Keep adding runs on `workflow_run.created` and removing them on `workflow_run.status_ended`, then test for open runs when `session.status_idle` arrives with `end_turn`. If one is open, continue reading.